**We reported an async tool call as finished, then the job produced a cleanup summary. Can I reopen the call, or at least wipe it from history and move on?**

Neither works the way you're hoping. With async tools on the Claude API, the final result closes the call: send nothing more for that `tool_use_id`, and drop the cleanup summary along with any other output that turns up afterward. The history has a rule too. Once the call has ended, the call and its first result (the one you sent with `"status": "running"`) stay in `messages` for as long as `messages` contain a later result of that call. While your final result is in the history, those two stay with it.